**Briefing: The Airwallex AgentOS Plugin for Claude**

*What it is.* Airwallex AgentOS is a plugin listed in the Claude plugin marketplace. Its listing says that the plugin brings "Airwallex's global financial infrastructure to Claude."

*How it is used.* According to the listing, a user orchestrates actions across their Airwallex account in plain language, which means stating the task in ordinary words.

*What the listing offers as examples.* Three sample tasks are named:

1. Setting up invoices from a PO, short for purchase order.
2. Onboarding suppliers from invoices.
3. Checking the current cash position across currencies.

The first two tasks start from a business document. In one case a purchase order is the input and invoices are the result, and in the other case invoices are the input and onboarded suppliers are the result. The third task is a question about the account's present state, namely how much cash is held across currencies. The listing introduces all three with "e.g.", so they are illustrations rather than a full catalog.

*What it is made of.* AgentOS bundles pre-built finance Skills with MCP servers, where MCP stands for Model Context Protocol. A public CLI, or command-line interface, connects the user's agent to Airwallex's capabilities. The listing therefore names three components: the finance Skills, the MCP servers and the public CLI.